**Do I have to fill in `title`, `resources`, `budget` and the rest every time I open a Managed Agents session? The parameter list looks long.**

No. In Claude Managed Agents, `client.beta.sessions.create()` requires two fields: `agent`, a reference to an agent you created beforehand, and `environment_id`, the ID string of the environment (the template used to provision the session's container). This TypeScript call is complete:

```ts
const session = await client.beta.sessions.create({
  agent: agent.id,
  environment_id: environmentId,
});
```

The others (`title`, `resources`, `initial_events`, `vault_ids`, `budget`, `async_tools` and `metadata`) are optional. Check them before you skip them, though, since `vault_ids`, `async_tools`, a `budget` and memory stores in `resources` cannot be added once the session exists.